Ingrid builds an internal assistant with the TypeScript Claude Agent SDK, and her coworkers type requests in their own words. She defined a helper agent labeled only "Helps with databases," and Claude rarely hands anything to it. She can't expect every coworker to know the helper's name.

The place to work is the subagent's `description`. A subagent is a separate agent instance that the main agent spawns for a focused subtask, and Claude matches tasks to it appropriately when the description explains exactly when to use it. Ingrid rewrites hers:

```typescript
agents: {
  "database-migration": {
    description: "Use when reviewing SQL migrations, rollback strategies, or data integrity checks",
    prompt: "You are a database migration reviewer.",
    tools: ["Read", "Grep", "Glob"]
  }
}
```

The new text names the tasks that should trigger delegation. Anyone who does know the name can also mention it in the prompt, which is the other fix when Claude doesn't delegate.